`thinking: {"type": "enabled", "budget_tokens": N}` is the Messages API setting that gives a model a fixed thinking budget. Claude Sonnet 5.6 does not accept it. A request to `claude-sonnet-5-6` that includes the setting fails with a 400 error carrying this message:

```text
"thinking.type.enabled" is not supported for this model. Use "thinking.type.adaptive" and "output_config.effort" to control thinking behavior.
```

The message names the replacement: adaptive thinking, in which the model determines when and how much to think, combined with an effort level.